**Sample Claude Code launcher script with a profile argument?**

*Need a minimal example. Value is `/opt/corp/launcher --profile cc`.*

This script suits that `CLAUDE_CODE_PROCESS_WRAPPER` value, which makes Claude Code start its own processes through `/opt/corp/launcher`:

```bash
#!/bin/sh
if [ "$1" = "--profile" ]; then
  profile="$2"
  shift 2
fi
# Your organization's setup for "$profile".
exec "$@"
```

The launcher's arguments arrive ahead of the Claude Code command. The `if` block stores the profile name, `cc`, in `profile`, and `shift 2` discards both `--profile` and `cc`. What is left in `"$@"` is the Claude Code command, which the final `exec` runs.

Replace the comment with your setup, and keep it quick: the launcher should reach `exec` within about three seconds per run. Claude Code v2.1.208 or later is required, and Windows ignores the variable.